**Turning off or removing Claude Code in VS Code**

Whether you want Claude Code's VS Code extension switched off or gone entirely, the starting point is the same: go to the Extensions view in VS Code and pick the **Claude Code** entry. If the extension should stop running but remain installed, choose **Disable**. If it should be removed from VS Code, choose **Uninstall**. The dropdown on the first of those buttons also offers **Disable (Workspace)** for the current workspace.